**Q: I'm writing a parser for what the Agent Battle Minecraft bot reports about itself. Which fields come back when I ask for its state?**

The bot's `GET /state` endpoint, in the Agent Battle workshop of anthropics/cwc-workshops, returns a JSON snapshot with twelve top-level fields:

```jsonc
{
  "connected": true,
  "position": {"x","y","z"},
  "health": 20, "food": 20,
  "time_of_day": 6000,
  "dimension": "minecraft:overworld",
  "inventory": [{"name","count","slot"}],
  "equipped":  {"hand", "armor": {"head","torso","legs","feet"}},
  "nearby_blocks":   [{"name","pos","distance"}],   // within 16, dedup by name (nearest)
  "nearby_entities": [{"name","type","pos","distance"}],
  "busy": false,
  "last_error": null
}
```

Those fields are `connected`, `position`, `health`, `food`, `time_of_day`, `dimension`, `inventory`, `equipped`, `nearby_blocks`, `nearby_entities`, `busy` and `last_error`. The `equipped` field splits into `hand` and `armor`, and armor has head, torso, legs and feet slots.